Users shouldn't be shown the same passage twice, yet the conversation sent to the Claude API has to keep every complete block. Both needs arise when a model refuses partway through a turn and a second model restarts text from the refused output. The answer is to delete the older version in the display only and never from `messages`. This handling belongs to the fallback block rules of Resumable Messages, the beta enabled by the `resumption-2026-10-08` header.